**Finding out where a Claude-authored commit or pull request came from**

A reviewer who sees a commit or pull request authored by the Claude GitHub App can follow its link back to the Slack thread where the work began. Inside Slack, messages that Claude posts appear as coming from the Claude app. This per-tool trail, where every action can be traced in the place it occurred, is how Claude Tag identifies its work. The feature runs in Slack and is available in beta to Team and Enterprise plans.